**Keeping control over the direction of an analysis**

Attempting an entire gene expression study in one pass leaves a researcher little room to follow the results that turn out to matter most. Working in steps with Claude preserves that room. Exploration and visualization come first, a look at the resulting patterns comes next, and closer study of particular pathways comes last, guided by what the review revealed. This incremental method of building a genomic analysis is called the checkpoint approach.